A retired schoolteacher has inherited a box of family papers from the 1930s and 1940s and wants to know whether a relative named in them joined the Nazi Party. She already uses Claude and wonders whether she can look up party members from there.

The Claude marketplace on claude.com lists a plugin for this purpose, called "NSDAP Archiv - DER SPIEGEL". NSDAP stands for the Nazi Party, and the listing sums up the plugin's function as "Search for NSDAP party members". It fits her question because, according to the listing, DER SPIEGEL has made the Nazi Party membership records searchable.

To get it, she opens the listing at https://claude.com/marketplace/plugins/nsdap-archiv-der-spiegel and selects "Add to Claude", a link that opens in a new tab.